A ferry operator's maintenance-log script sends messages to a Claude Managed Agents session (beta) without the Anthropic SDK. Its author wants Claude's server-side spans to nest under the script's own trace.

The Claude API reads trace context from the W3C `traceparent` header. In Python, `TraceContextTextMapPropagator().inject(headers)` copies the active span's context into a headers dict before the call:

```python
import os
import httpx2
from opentelemetry.trace.propagation.tracecontext import TraceContextTextMapPropagator

headers = {
    "x-api-key": os.environ["ANTHROPIC_API_KEY"],
    "anthropic-version": "2026-10-21",
    "anthropic-beta": "managed-agents-2026-04-01",
    "content-type": "application/json",
}
TraceContextTextMapPropagator().inject(headers)

httpx2.post(
    f"https://api.anthropic.com/v1/sessions/{os.environ['SESSION_ID']}/events",
    headers=headers,
    json={
        "events": [
            {
                "type": "user.message",
                "content": [{"type": "text", "text": "List overdue engine checks"}],
            },
        ],
    },
)
```

The POST delivers a `user.message` event to the session's events endpoint. Run it while the script's span is active. If the injected header's sampled flag is off, the API doesn't emit the request's span or the spans under it.